**When a fallback model uses its own default thinking type**

A server-side fallback attempt in the Claude Messages API can run with the thinking type its model uses for requests that omit thinking. That happens when the request configures none, when the entry passes `null`, or when the model lacks the request's type, except that an unsupported `between_tools` turns into `disabled` on models supporting it. The request's `thinking.display` is still honored wherever the fallback model allows. Under the `server-side-fallback-2026-07-01` beta header, these rules resolve the `thinking` field of a `fallbacks` entry.

```json
{
  "thinking": {"type": "enabled", "budget_tokens": 1024, "display": "omitted"},
  "fallbacks": [{"model": "<substitute model>", "thinking": null}]
}
```